**Does a directory listing for Claude's text editor tool go back as a brand-new conversation, or appended to the one I have?**

Append it to the existing conversation. When Claude sends a `view` command through the text editor tool (`str_replace_based_edit_tool`), take the path out of its tool use request and either list the directory or read the file at that path. Then continue the same Messages API conversation with a new message whose role is `user` and whose content includes a `tool_result` content block, the block that carries a tool's output back to Claude. Files and directories are returned the same way. If your tool definition sets `max_characters`, truncate file contents to that length before sending them.